Asking `claude-opus-5-6` to summarize a PDF that was uploaded through the Claude Files API takes a user message with two content blocks: the document and the instruction. With the Anthropic C# SDK, version 12.41.0 or later and no beta header, the document block is a `DocumentBlockParam` whose source is a `FileDocumentSource` holding the file ID. Here `meta.ID` comes from the upload's `FileMetadata`.

```csharp
var userMessage = new UserMessageParam
{
    Content = new List<ContentBlockParam>
    {
        new DocumentBlockParam { Source = new FileDocumentSource { FileID = meta.ID } },
        new TextBlockParam { Text = "Summarize this document." },
    },
};

var message = await client.Messages.Create(new MessageCreateParams
{
    Model = "claude-opus-5-6",
    MaxTokens = 1024,
    Messages = [userMessage],
});
```